**Code review: turning off workflow runs**

The change under review creates an agent in Claude Managed Agents through `POST /v1/agents` (beta header `managed-agents-2026-04-01`). Its author wants session threads but no workflow runs.

```json
{
  "multiagent": {
    "type": "multiagent_20261001",
    "subagents": {},
    "workflows": null
  }
}
```

**Comment on `"workflows": null`.** This line does the opposite of what was intended. In a `multiagent_20261001` configuration, null means "use the default", on create as well as on update, and `workflows` defaults to enabled. The agent would be able to start workflow runs, each of which follows a plan, a program the agent writes. Such a plan can use saved predefined agents and also inline agents that it defines itself and that are not saved.

**Comment on `"subagents": {}`.** Every object that is sent needs its `type`. Write `{"type": "enabled"}`, or drop the key on create, since `subagents` is enabled by default. The third member, `advisor`, defaults to disabled and can stay out. The three members are toggled independently.

```json
{
  "multiagent": {
    "type": "multiagent_20261001",
    "subagents": {"type": "enabled"},
    "workflows": {"type": "disabled"}
  }
}
```

**Comment for later updates.** Once this configuration is stored, an update of the same type is merged into it level by level. Omitting `workflows` keeps it disabled, while sending null turns it back on. An object whose `type` differs from the stored one replaces the stored object, with omitted keys taking defaults, and any `predefined_agents` list that is sent overwrites the old list. Remaining validation is applied to the merged result.